**`user.message` and `user.define_outcome` as opening events**

`user.message` and `user.define_outcome` are the only event types that Claude Managed Agents (beta, header `managed-agents-2026-04-01`) accepts in `initial_events`, the CreateSession field that sends events at creation. `system.message` is not accepted there, and neither is any tool-result kind, such as `user.custom_tool_result`. An outcome event needs a `rubric`.

```json
"initial_events": [
  {
    "type": "user.define_outcome",
    "description": "Build a DCF model for Costco in .xlsx",
    "rubric": { "type": "file", "file_id": "file_01..." }
  }
]
```